A developer at a landscaping firm has finished defining planting guides as resources on a Model Context Protocol (MCP) server. Resources are data the server exposes for direct inclusion in prompts to Claude. His chat application still cannot use any of it, and he wonders which piece is missing.

The missing piece is resource support in the MCP client. Defining resources on the server is only half of the work, because the client needs a way to request and use them. The MCP client is the bridge between the application and the MCP server, and it handles the communication and the data parsing. In Python, he adds a `read_resource` function to the client that takes a URI, asks the server for that resource and parses the reply. His application calls the function and puts the guide's contents into the prompt.